**Compute limits on the self-hosted Agent Proxy's AWS identity**

Claude Code's self-hosted Agent Proxy signs sessions' requests as its own AWS identity when an entry in its secrets file sets `identity: aws_credentials`. Grant that identity only what sessions' calls need. It should have no rights to manage VMs, and no rights to deploy or run code, in any AWS account that has the proxy, the proxy's identity, the proxy's secrets, a runner, or the orchestrator. By default, sessions can make whatever calls the identity is permitted on the entry's hosts, so its permissions are the limit to rely on.